**Building an HSM-protected symmetric key for Claude in the browser**

The target for customer-managed encryption keys (CMEK) with Claude is an HSM-protected, symmetric, labeled Google Cloud KMS key. In the **Create key** form, Symmetric encrypt/decrypt goes under **Purpose** and Google symmetric key under **Algorithm**. Generated key is the **Key material**, and HSM is the **Protection level**. The organization label, `anthropic-org-<ORGANIZATION_UUID>` set to `true` with the Anthropic organization ID in lowercase, is entered through **Additional settings** > **Add label**. The path to this form begins at the Google Cloud console's Key management page, inside a key ring.